**Anatomy of the run-following loop**

The run-following loop for Claude Managed Agents (beta) opens the event stream and then sends the task message. It tracks each dynamic workflow run from `workflow_run.created` to `workflow_run.status_ended`, ignoring `workflow_run.error` as an ending, and answers custom tool calls whose `evaluated_permission` is `allow` on arrival. Other idles keep it waiting, so `budget_reached` and `retries_exhausted` need separate handling. The Python SDK excerpt omits the send and the tool branch.

```python
open_runs: set[str] = set()
for event in stream:
    match event.type:
        case "workflow_run.created":
            open_runs.add(event.workflow_run_id)
        case "workflow_run.status_ended":
            open_runs.discard(event.workflow_run_id)
        case "session.status_idle":
            if not open_runs and event.stop_reason.type == "end_turn":
                break
        case "session.status_terminated":
            break
```